**I'm new to Zoom's Video SDK and want to build native phone apps. Am I right that the Zoom plugin treats Android and iOS as separate native guides where I build the interface myself?**

Yes. The Zoom plugin for Claude, in the anthropics/knowledge-work-plugins repository, has a skill called `build-zoom-video-sdk-app` with one guide per mobile operating system, and it labels both SDKs "native mobile custom UI". The Android guide, `android/SKILL.md`, describes the Android Video SDK as native mobile custom UI with tokenized sessions. Its counterpart, `ios/SKILL.md`, describes the iOS Video SDK as native mobile custom UI with a delegate-driven lifecycle. A custom UI is the norm for Video SDK, which the skill presents as a fully custom interface that the developer builds.